The freshness guide for community skill authors in the legal-builder-hub plugin (Anthropic's claude-for-legal repository) explains why skills should declare freshness fields such as `last_verified`. A skill last touched two years ago can keep shipping a retired regulation, and "byte-identical files look current to a commit-based updater forever." According to the guide, the harm lands when the user invokes the skill and relies on the stale content, not at install, when the user read a warning that has since been forgotten.